**Total beginner with keyless auth here. The GitHub Actions job for `ant apply` has four `ANTHROPIC_*` variables. What goes in each, and does the CLI create those things for me?**

You create the federation rule and the service account yourself, before the job runs. The variables tell the `ant` CLI how to authenticate to the Claude API through Workload Identity Federation:

```yaml
env:
  ANTHROPIC_FEDERATION_RULE_ID: fdrl_...
  ANTHROPIC_ORGANIZATION_ID: 00000000-0000-0000-0000-000000000000
  ANTHROPIC_SERVICE_ACCOUNT_ID: svac_...
  ANTHROPIC_IDENTITY_TOKEN_FILE: /tmp/gha-jwt
```

The first is the ID of your federation rule, which starts with `fdrl_`. The second is your organization's UUID, so replace the zeros. The third is the service account's ID, prefixed `svac_`. The last is a file path, not a token: an earlier step in the job writes GitHub's OIDC identity token there before `ant apply` runs.